# Flashcards: Claude computer use versions, defaults and options

The computer use tool gives Claude screenshot, mouse and keyboard control of a desktop. Its current form, `computer_toolset_20260801`, is a client toolset whose actions are called members.

**Front:** What event makes an upgrade to the toolset necessary?
**Back:** A move to a model, such as Claude Opus 5.6, that accepts the toolset but not the integration's version. On the models listed for them, the beta versions `computer_20251124` and `computer_20250124` go on working untouched. Either one upgrades through the same ten changes, applied together.

**Front:** A toolset entry has no `configs`. Can Claude zoom?
**Back:** Yes. Zoom is on by default in the toolset, the reverse of the earlier `enable_zoom`, which defaults to `false`.

**Front:** The environment has no zoom implementation. What are the choices?
**Back:** Build the `zoom` action, or add `"configs": {"zoom": {"enabled": false}}`.

**Front:** Where does `defer_loading` go?
**Back:** Into `configs`, not on the toolset entry, with one identical value across all enabled members. Other options that client toolset entries do not support are removed.

**Front:** What follows from sending `fine-grained-tool-streaming-2025-05-14` with the toolset?
**Back:** A 400 error. Set `eager_input_streaming: true` on each user-defined tool that needs fine-grained streaming. If the field is absent, fine-grained streaming is off and nothing reports it.

**Front:** Among `computer_20251124` models, how do Claude Sonnet 4.6, Claude Opus 4.6 and Claude Opus 4.7 compare on clicking?
**Back:** Claude Sonnet 4.6 is more precise than Claude Opus 4.6 and tolerates heavy downscaling better. Claude Opus 4.7 is about level with Claude Sonnet 4.6 and requires less downscaling because its resolution limit is higher.